# Code review: host entries for the Claude Desktop on 3P browser keys

An administrator submitted this managed configuration for the built-in browser in Claude Desktop on 3P (third-party deployments):

```json
{
  "builtinBrowserDefaultDomainPolicy": "block",
  "builtinBrowserAllowedDomains": ["example.com", "*.co.uk", "$packageManagers"],
  "builtinBrowserBlockedDomains": ["*"]
}
```

**The policy line.** `block` replaces the default, `allow`, so Claude opens only allowed sites, and they open even if `allowedEgressHosts` omits them. Users keep the ability to view any site. All three keys need version 2.2553.0 or later.

**The allowed list.** Its entries follow the plain-entry format of `allowedEgressHosts`, with exceptions. `example.com` matches `www.example.com` too but no other subdomain, so `docs.example.com` is not covered. `*.co.uk` is a wildcard on a public suffix and is ignored. `$packageManagers` is ignored as well, and a bare `*` would be. Only the first entry has any effect.

**The blocked list.** A `*` here does nothing under `block`. Under `allow`, the same entry blocks every external site. This key also uses the plain `allowedEgressHosts` format, without `$packageManagers`, and has the same `www` rule.

```json
{
  "builtinBrowserDefaultDomainPolicy": "block",
  "builtinBrowserAllowedDomains": ["example.com", "docs.example.com"]
}
```

**A third list with its own rules.** The author also asked about `builtinBrowserClientCertificateHosts` (since 5.11492.0), the sites that receive a client certificate from the device. There a bare `*` admits every site. The accepted forms are `host`, `host:port`, and `*.example.com` for subdomains only. IPv6 addresses go in brackets, as in `[2001:db8::5]`, and a single-label name such as `intranet` is matched exactly. When a TLS-inspecting proxy requests a certificate in a site's place, the entry names the site and not the proxy. Only machine-wide device management can set that key.